**Do the two customer-owned storage events from Anthropic need separate code paths? I was going to branch on `data.type` right away.**

They can share one path to begin with. For either `external_storage.failed` or `external_storage.recovered` (organization webhooks, in beta on the Claude API), return a `2xx` first. Then take the bucket ID from `data.id`, call `GET /v1/organizations/external_storage/{external_storage_id}` with the `anthropic-beta: efs-2026-10-01` header and an Admin API key or `org:admin` token, and branch on `status.healthy` in the response.

Read that field with its age in mind. The request doesn't test the bucket live. `status.healthy` tells you whether the bucket passed the latest Anthropic check that reached a result, and `status.last_checked_at` tells you when that check ran.